# The `strategic-brief` Command in the Chief of Staff Agent

Anthropic's claude-cookbooks repository on GitHub contains recipes for building agents with the Claude Agent SDK. One of them, the chief of staff agent example, includes a custom slash command called `strategic-brief`. The command is a reusable prompt stored as a file at `claude_agent_sdk/chief_of_staff_agent/.claude/commands/strategic-brief.md`.

The file is written in Markdown and has two parts. At the top sits YAML frontmatter, a block of metadata between two `---` lines, which holds a `name` field and a `description` field. The prompt body follows. The file opens like this:

```markdown
---
name: strategic-brief
description: Generate a comprehensive strategic brief by coordinating analysis from both financial and talent perspectives
---

Create a strategic brief on: $ARGUMENTS

Coordinate with both the financial-analyst and recruiter subagents to provide:
```

The `description` states the purpose: a comprehensive strategic brief that draws on a financial perspective and a talent perspective together. In the first line of the body, `$ARGUMENTS` is a placeholder that stands for the topic of the brief.

Two subagents, the helper agents that Claude is told to coordinate with, supply those perspectives. The `financial-analyst` subagent is assigned to the Financial Analysis section, and the `recruiter` subagent is assigned to the Talent Perspective section.

The rest of the body lays out five sections in this order:

1. Executive Summary
2. Financial Analysis
3. Talent Perspective
4. Strategic Recommendation
5. Alternative Options

A closing instruction sets the audience and style of the document: "Format for board-level presentation with clear sections and data-driven insights."